One verification run against Anthropic's Access Transparency transparency log (beta) shows that the log is consistent today. Showing that it has stayed consistent since you started watching takes something carried over from earlier runs, and those runs should happen at least daily, with hourly also a reasonable cadence. Whatever carries over must be kept somewhere durable. The item to keep is the last checkpoint you verified, the signed document stating the log's origin, its size and the root hash covering all of its entries.